**Q: Our browser agent mostly reads page text and rarely takes screenshots. Does sticking to text make the tool results free?**

Text results still cost tokens. Claude's browser use tool is billed under standard tool use pricing, and both kinds of tool result count. Screenshot and zoom images are billed as image input. Text returned to Claude, such as accessibility trees, page text, and console or network entries, consumes tokens as well. All of this is in addition to the overhead of declaring `browser_toolset_20260801`, about 6,600 input tokens with default members.

Budget separately for anything else the agent carries. The computer use tool, the bash tool, the text editor tool and tools you define yourself each have their own token costs when used alongside browser use.